**Matching an operations task to a skill**

Forecasting utilization calls for `capacity-plan`, and getting a change ready for approval calls for `change-request`. Audit readiness belongs to `compliance-tracking`. Writing a process down is the job of `process-doc`, while improving one falls to `process-optimization`. Operational risks go to `risk-assessment`. All six of these task-specific skills come in a single package in the Claude plugin marketplace, the Operations plugin.